An organization's legal name, address, and business registration number are the details that Anthropic asks for when someone verifies on that organization's behalf. Company details alone are not enough: the person should also have a valid, physical government-issued photo ID in hand, plus a camera phone in case a live selfie is needed. Together these are the requirements for business verification on Claude.